**Is there a ready-made Claude prompt for base, upside and downside forecasts?**

Don't want to wordsmith it. Just need something I can paste.

Claude Academy recommends this prompt for forecast scenarios:

```
Pull the latest actuals into the driver model, extend it through the next four quarters, and run base, upside, and downside scenarios. For each scenario list the assumptions you changed and by how much, then write a one-page memo explaining what drives the difference between them in plain English for the leadership review.
```

Copy it into Claude once your driver model is somewhere Claude can reach, such as a working folder you have given it access to in the Claude desktop app. The first sentence covers the modelling work, and the second asks for the assumptions log and the leadership memo.